With a hackathon demo due in an hour, a student wants his weather-lookup tools for Claude reachable on the public internet quickly, without paying for hosting.

The `build-mcp-server` skill in Anthropic's `mcp-server-dev` plugin names Cloudflare Workers as the fastest path for deploying a remote MCP server, meaning a server that users reach by URL. Its remote HTTP scaffold reference describes the route as "two commands from zero to a live `https://` URL on the free tier."

One condition matters before he begins. The Cloudflare Workers path uses a Workers-native scaffold, not Express, so it is a different starting point from the skill's Express-based TypeScript scaffold, which is meant for Node hosts. The Workers steps are covered in the skill's reference file `deploy-cloudflare-workers.md`.